**`mcp_servers` and `mcp_server_errors`**

`mcp_servers` and `mcp_server_errors` are array fields on Claude Code's `system/init` event, the session metadata event in the `stream-json` output of `claude -p`. `mcp_servers` lists the MCP servers in the session, each with `name` and `status`. `mcp_server_errors` lists `--mcp-config` entries that config validation skipped, each with `name`, `type`, and `message`; these servers don't appear in `mcp_servers`. Claude Code omits the `mcp_server_errors` key when there are no errors, which lets a CI gate fail on a non-empty array.